An analyst at a logistics firm keeps a sticky note of chart rules: which graph suits which data, which color pairs are hard to tell apart. He retypes it whenever he asks Claude Code to build a delivery dashboard.

The `/dataviz [request]` skill, bundled with Claude Code, supplies design guidance for charts, graphs, and dashboards. Claude chooses the chart form that fits the data and assigns color by role. A bundled script validates the palette for colorblind safety and contrast, and Claude applies rules for marks, interaction, and accessibility.

```
/dataviz dashboard of late deliveries by depot and week
```

One job stays with him. The skill uses a brand-neutral placeholder palette, so he replaces those colors with his company's own.